The **Compliance API** toggle in Claude Console can be switched off by an organization admin. This holds for a standalone Claude Console organization (one with no parent organization) that does not have Enterprise Frontier Safeguards. Switching it off has a lasting cost: activity that goes unrecorded while the Compliance API is off can't be recovered later.